**An absent turn is not evidence that nothing was stored**

A Claude Enterprise local session transcript can be captured normally yet contain a single turn with empty content. Anthropic's data-handling policies can withhold content from the Compliance API, down to individual turns, and such content carries the general label for a turn with no available content. A reader therefore cannot conclude from the label that a stored record never existed. On the Compliance API local session messages endpoint, that label is `provenance.reason` of `not_captured`, under `provenance.type` of `content_unavailable`.